Reusing one agent definition across platforms leaves the JSON body unchanged in Anthropic's examples, and the headers `anthropic-version: 2026-10-21` and `anthropic-beta: managed-agents-2026-04-01` stay the same as well. Three things vary: the URL, the way the caller authenticates and the way the workspace is given. Claude Platform on AWS sends the workspace in an `anthropic-workspace-id` header, Google Cloud (Anthropic managed) puts it in the URL path, and the Claude API example names none. Each call is the Create Agent operation of the Managed Agents beta.